**Which attachment types actually preview in the hill-climbing report, and what happens to a PowerPoint?**

The full report viewer for Claude API eval hill-climbing chooses the display from the attachment's `kind` field:

| `kind` | Display |
|---|---|
| `image`, `svg` | inline |
| `html` | sandboxed, scrollable iframe |
| `pdf` | the browser's native viewer |
| `json`, `text` | a `<pre>` block |

Each of these previews has a Hide/Show toggle. Anything else shows as a download chip. That covers kind `file`, which is what formats such as docx and pptx use, so your PowerPoint deck will be offered for download and won't be previewed in the page.